**Q: I'm starting a new agent project on the Claude API and figured I'd just grab the most powerful model available. Which one is that, and is there any reason not to?**

The most capable model that Anthropic opens to all customers is Claude Fable 5.2, model ID `claude-fable-5-2`. It is the current release in the Fable line, built for demanding reasoning and long-horizon agentic work, meaning tasks where an agent works through many steps.

It still shouldn't be your first pick by default. For most workloads, begin with Claude Opus 5.6 (`claude-opus-5-6`), run your evals, and try a higher effort setting if the results disappoint. Move to Claude Fable 5.2 when Claude Opus 5.6 at higher effort still falls short on those evals.